Tom, a QA engineer, had a browser tool return a screenshot in Claude Code and wants the full-resolution picture. He also asked Claude to save a file from a connected app and can't find it.

Both are under `~/.claude/`. MCP (Model Context Protocol) servers give Claude external tools, and full-size copies of images those tools return go in `projects/<project>/<session>/tool-results/`. That folder also takes large tool outputs spilled to separate files and any of Tom's messages too long to send whole. The connector file is in `projects/<project>.<hash>/connector-downloads/`.

A third folder, `projects/<project>/<session>/mcp-tasks/`, stores what a resumed session needs to pick up its running MCP tasks again, plus finished results that Claude has yet to read. Claude Code clears all three locations once files exceed `cleanupPeriodDays`, which is 30 days unless changed.